Samir is writing the failure handling for an internal portal where managers approve the tools that employees want connected to Claude. He assumed every named failure would arrive with status 400 and wants a complete table of cases.

The portal calls the Admin API's Approve Connector Request endpoint, `POST /v1/organizations/connector_requests/{directory_connector_id}/approve`, which enables a directory connector and approves the members waiting on it. Two codes belong in his table beside the connector-specific ones: `cmek_key_disabled`, returned with HTTP status 400, and `sandbox_egress_restricted`, returned with HTTP status 403. Both appear as the value of `error.details.error_code` in the response body, so he reads that field on 403 responses as well as on 400 responses.

The Connectors API is in beta, needs `anthropic-beta: ce-connectors-2026-09-16`, and serves Claude Enterprise organizations only, excluding those with HIPAA readiness enabled.